**A `400` after adding a user profile ID on Bedrock**

If an Amazon Bedrock request returns a `400` once it includes a user profile ID, check the model. All models there take the ID apart from Claude Opus 4.1, where including it can cause that failure. Batch inference jobs are the second place to omit the ID. Omitting it has a consequence: that traffic goes unattributed, since Bedrock requests are tied to an end customer only when they carry the ID.